# Platform team memo: one procedure across clouds for thinking-block 400s

Teams here reach Claude through several providers and have asked whether the "bound to a different conversation" error needs separate handling for each. The error means that a thinking block failed the prefix check, which looks at the content in front of the block.

**Coverage.** The fix is stable on Microsoft Foundry, Claude Models on Google Cloud (Google managed and Anthropic managed alike), Claude Platform on AWS, Amazon Bedrock including bedrock-runtime, and the Claude API. It applies to these models:

- claude-opus-5-6 and claude-opus-5-5
- claude-sonnet-5-6 and claude-sonnet-5-5
- claude-haiku-5-5
- claude-fable-5-2 and claude-fable-5-1
- claude-mythos-5-2 and claude-mythos-5-1

**Retries.** Please exclude this error from automatic retries. An identical request cannot succeed, because the history it carries still includes what the code changed.

**Today's remedy.** Setting `thinking.block_binding.prefix_mismatch_behavior` to `"drop_block"`, with the beta `thinking-binding-controls-2026-08-01`, makes the API drop the invalid thinking, and the errors stop. It can cost more and can affect quality and latency. If your requests turn thinking off, or the change was removing a secret, personal data or injected text, remove the thinking by hand in place of this step.

**The lasting remedy.** Make the integration append-only, so that earlier content stays as it was sent. Begin by identifying the change. Read the 400 error first, since it can say what differs. To trace the change to the code that makes it, run these two commands, the second one in Claude Code from within that code's repository:

```text
claude update
/claude-api preserved-thinking-migration
```

Looking by hand is also an option.